**The wait tool and the prompt cache**

The wait tool belongs to async tools in the Claude Messages API, and it is the tool that Claude calls to wait on calls that are still running. It is declared as an entry in `tools`. Adding that entry partway through a conversation changes `tools`, and the change invalidates the prompt cache. Declare the wait tool on the first request of the conversation to avoid that invalidation.